**Worked example: a five-ticket support run with a 5,000-token compaction threshold**

The Claude Cookbook tutorial of November 24, 2025 ran a customer service agent through five tickets using the Anthropic Python SDK tool runner. Each ticket took seven steps: fetch, classify, research, prioritize, route, draft and complete. SDK-based compaction, which replaces the conversation history with a summary, was configured as follows, where `MODEL`, `tools` and `messages` hold the model name, the ticket tools and the task prompt.

```python
runner = client.beta.messages.tool_runner(
    model=MODEL,
    max_tokens=4096,
    tools=tools,
    messages=messages,
    compaction_control={"enabled": True, "context_token_threshold": 5000},
)
for message in runner:
    messages_list = list(runner._params["messages"])
    print(message.usage.input_tokens, len(messages_list))
```

The threshold of 5,000 was chosen so that compaction would trigger automatically after several tickets. Claude could then retain completion summaries, shed bulky tool results such as full knowledge base articles and drafted replies, and begin the next batch with a small context.

Turn 1 sent 1,537 input tokens and 1 message. The history gained two messages per turn, reaching 31 messages and 4,934 input tokens on turn 16. Compaction fired after that turn, and the count dropped from 31 to 1.

That drop is the signal to look for. Comparing `len(list(runner._params["messages"]))` with the previous turn's value reveals a compaction whenever the number decreases. Reading `messages_list[-1]["content"][-1].text` at that moment returned the `<summary>` block, which recorded two tickets as completed and the third as in progress with its remaining steps.

This SDK-based method is intended for older models or for a cheaper summarization model. Server-side compaction is the recommendation for Opus 4.6.